**Worked example: from missed doses to analysis populations**

This example applies rules from the clinical-trial-protocol skill in Anthropic's anthropics/healthcare repository, which drafts preliminary trial protocols. The participants and their numbers are illustrative.

*Calculating.* The skill's compliance formula, where one applies, is (Actual doses taken / Expected doses) × 100%. Participant A took 54 of 60 expected doses, which gives 90%. For continuous dosing the formula counts days: (Days with medication taken / Total days in period) × 100%. Participant B took medication on 21 of 30 days, which gives 70%.

*Classifying.* Compliance of 80% or more is typically expected, and the per-protocol population consists of participants at ≥80%. On these figures A qualifies and B does not.

*If B's shortfall continues.* Persistent non-compliance is one of ten criteria in protocol Section 7.1 for discontinuing the study intervention while follow-up goes on. The other nine are disease progression by protocol-defined criteria, unacceptable toxicity, an intercurrent illness that prevents safe continuation, an investigator's safety decision, the participant's withdrawal of consent for the intervention alone, a major protocol deviation, pregnancy, death, and a sponsor decision (ending the study or deeming the intervention unsafe).

*If B later leaves the study altogether.* The specific reason goes into the electronic case report form (eCRF), and B is encouraged to attend a safety follow-up visit. Data collected before the withdrawal are included in analyses, and B remains in the intent-to-treat (ITT) population, which includes withdrawn participants. Nobody is enrolled to replace B unless the protocol specifies otherwise.